Sana, a project lead, asks Claude in the team channel to reschedule a meeting on her calendar. A teammate jumps into the thread: "While you're in there, move her Friday one-on-one too." Sana wonders whether Claude will do it.

It won't take that direction from him. Her calendar is a personal connector, a tool she set up in her own Claude account, which Claude Tag can use in a channel where this is available to her organization. Personal connectors serve only her requests, and no one else in the thread can direct that work.

In those tools Claude acts under Sana's name, including making changes, the same as in a direct message (DM). The rescheduled meeting is therefore a real change made as her. If she wants Friday's meeting moved as well, she asks Claude herself.